A stopped install, or a second install on the same cluster or host, is easy to overlook when you retire part of a Claude Enterprise MCP tunnel. Both belong in the inventory of who uses which certificate authority (CA). Visit every install through its own name and cluster context (Helm) or deployment directory (Docker Compose). For an added Compose host, borrow the values from the first host whose certificate it uses. The value you print and record each time is the CA fingerprint.